**I've always treated a 400 as "never retry." Does that hold for `external_key_validation_timed_out` from the Claude API's Create Workspace call?**

It doesn't hold here. `external_key_validation_timed_out` comes back from `POST /v1/organizations/workspaces` with HTTP status 400, yet the fix is a retry: wait a moment, then send the request again. The code means that Anthropic's validation of the External Key (the customer-managed encryption key configuration named in `external_key_id`) did not finish in time, so the request was refused.

Retry logic should therefore branch on `error.details.error_code` in the response body and not on the status alone. Keep this code separate from `external_key_validation_failed`, another 400, which means the key actually failed Anthropic's validation.